The README of the Ralph Loop plugin for Claude Code names four prompt-writing best practices: clear completion criteria, incremental goals, self-correction and escape hatches. For the first, it marks "Build a todo API and make it good." as a bad prompt and offers this one as good:

```markdown
Build a REST API for todos.

When complete:
- All CRUD endpoints working
- Input validation in place
- Tests passing (coverage > 80%)
- README with API docs
- Output: <promise>COMPLETE</promise>
```

The last line is the completion promise, the phrase that signals the task is finished.